**Finding an end customer's Zoom trial details**

Either an end customer's Zoom account number or the trial ID is enough to look up that customer's trial details in the Zoom Commerce API. The lookup is a GET request against the base URL `https://api.zoom.us/v2`, using this path template:

```http
GET /commerce/trials/{trialReferenceId}
```

The Commerce endpoint inventory of the partner-built Zoom plugin for Claude, in the GitHub repository anthropics/knowledge-work-plugins, names this operation `getTrialDetails`.